# Console and GUI Message Loops for the Zoom Video SDK on Windows: A Comparison

On Windows, the Zoom Video SDK reports events such as a user joining or video starting by posting a message to the thread's message queue. A callback runs only after the application's message loop retrieves that message with `PeekMessage` or `GetMessage` and dispatches it, and messages that are never processed produce no callbacks. The Zoom plugin's Windows Video SDK guide shows one loop for console programs and another for GUI programs.

| | Console application (no GUI) | GUI application (standard WinMain) |
|---|---|---|
| Origin of the loop | Written after `joinSession()` | Already present, but it must be running |
| Retrieval call | `PeekMessage(&msg, NULL, 0, 0, PM_REMOVE)` | `GetMessage(&msg, NULL, 0, 0)` |
| Structure | Inner loop inside `while (running)` | Single loop |
| Pause | `Sleep(10)`, to avoid 100% CPU | None in the example |

The console form stops when it sees `WM_QUIT` and dispatches every other message:

```cpp
bool running = true;
while (running) {
    MSG msg;
    while (PeekMessage(&msg, NULL, 0, 0, PM_REMOVE)) {
        if (msg.message == WM_QUIT) {
            running = false;
            break;
        }
        TranslateMessage(&msg);
        DispatchMessage(&msg);
    }
    Sleep(10);
}
```

The WinMain form is the standard loop, and having it in the code helps only if it is actually running:

```cpp
MSG msg;
while (GetMessage(&msg, NULL, 0, 0)) {
    TranslateMessage(&msg);
    DispatchMessage(&msg);
}
```

A loop of either shape has to run on the right thread. Callbacks are tied to the thread that called `joinSession()`, so the loop must run on the same thread that calls the SDK methods. If a worker thread joins the session, a loop on the main thread does not deliver its callbacks.